**Why a Zoom Windows Meeting SDK login fails: codes 0 to 6**

An incorrect password produces login code 3, `LoginFail_WrongPassword`, in the Zoom Windows Meeting SDK. A user who does not exist gives code 2, `LoginFail_UserNotExist`, and a locked account gives code 4, `LoginFail_AccountLocked`. Too many failed attempts map to code 6, `LoginFail_TooManyFailedAttempts`. Disabled email login is code 1, `LoginFail_EmailLoginDisable`, while an unsupported SDK version is code 5, `LoginFail_SDKNeedUpdate`. The initial status has code 0 and the name `LoginFail_None`. These mappings are listed in the Zoom plugin's Windows troubleshooting guide in anthropics/knowledge-work-plugins, written for v6.7.2.26830.